# How to find a sponsor for an MCP SEP

A Specification Enhancement Proposal (SEP) for the Model Context Protocol (MCP) cannot enter formal review until a working group or the Core Maintainer group sponsors it. Working groups are where most proposals begin, so this is the usual path.

1. Compare your idea with the current focus on the MCP roadmap. Proposals outside its priority areas wait longer and must clear a higher bar.
2. Take the idea to the working group that covers the area, either in its Discord channel or at one of its meetings. An interest group can help frame the problem first, but sponsorship comes from a working group.
3. Reach consensus in the working group and draft a SEP that the group wants to sponsor. While doing so, read the design principles, try the idea as an extension first where its shape allows, and build a prototype that meets the Prototype Requirements.
4. The working group then brings the SEP to the Core Maintainers for review.

**When no working group fits.** If an interest group covers the area, it can start a working group through the forming-a-group process, and that new group sponsors the SEP. This is the normal path for areas an interest group owns. If neither kind of group exists, propose a new working group through the same process. A thread in `#general` on Discord can help you recruit members.

**While you wait.** An unsponsored proposal remains a draft pull request labeled `wg-support-needed`, with its `Status` header unset. It is not yet in the SEP process. After 180 days with no sponsor it is marked `dormant`, and it returns to `draft` once a sponsor is found and the PR is reopened.